Review data retention ahead of any migration to Claude Models on Google Cloud (Anthropic managed) in which workloads count on an existing retention arrangement. Two things can catch a team out. An arrangement made for a different Anthropic organization isn't inherited, and a new one might leave some models out. The person to contact is your Anthropic account representative, and the arrangement to ask for is zero data retention, or ZDR.